Shoppers on a furniture site type questions into a small help box and leave if the answer lags. The developer's employer happens to be verified for Claude Mythos 5.2, so she used it by habit, and now both the wait and the bill look high for such short replies.

All four models below offer a 1M context and 128K maximum output, so switching loses no capacity:

| Model | Input / output per million tokens | Latency |
| :-- | :-- | :-- |
| Claude Mythos 5.2 | $8 / $40 | Moderate |
| Claude Opus 5.6 | $4 / $20 | Moderate |
| Claude Sonnet 5.6 | $2 / $10 | Fast |
| Claude Haiku 5.5 | From $0.10 / $0.50 | Fastest |

Claude Sonnet 5.6 and Claude Haiku 5.5 improve both cost and speed rating, while Claude Opus 5.6 only lowers cost. The ratings are relative to the current lineup; actual latency depends on prompt length, output length and thinking effort.